**Q: So here's my mess: my single-cell samples come from different batches, but also from different donors and different technologies. Can I tell scVI about all three, or do I get only one batch column?**

You can register all three. The scRNA-seq integration reference in the scvi-tools skill of Anthropic's bio-research plugin includes categorical covariates beyond batch by passing `categorical_covariate_keys` to `scvi.model.SCVI.setup_anndata`, the call that registers your data with scVI. The argument takes a list, `["donor", "technology"]` in the reference's example, and it goes alongside `layer="counts"` and `batch_key="batch"`, which stay in the call. The model is then created and trained:

```python
scvi.model.SCVI.setup_anndata(
    adata,
    layer="counts",
    batch_key="batch",
    categorical_covariate_keys=["donor", "technology"]
)

model = scvi.model.SCVI(adata, n_latent=30)
model.train()
```